`bid_decision_state` is a field on the intake form written by the `customer-inquiry-intake` skill of the Claude for Manufacturing plugin. The form leaves the skill with the same value every time:

```
bid_decision_state: draft
```

Only an estimator moves it to `confirmed` or `declined`, and the form records who did so and when. The skill's reason is that a form arriving at `quote-build`, the skill that consumes it, already marked confirmed by the skill that wrote it "is not a gate at all".